`eager_input_streaming: true` is the recommended default for user-defined tools in streamed Claude API requests. It makes tool input stream as it is generated, without the API's buffering. A request counts as streamed when it uses `client.messages.stream(...)`, passes `stream=True`, or runs through the SDK tool runner (beta) with streaming on. In those requests the field goes on each user-defined tool, except when the client has no way to handle invalid JSON.